**Q: I haven't defined a single subagent in my Claude Agent SDK project. That means Claude can't delegate anything to one, correct?**

That's mistaken. The Claude Agent SDK has a built-in subagent named `general-purpose`, and Claude can invoke it at any time through the Agent tool, which is the tool Claude uses to call subagents. You don't have to define anything for it to exist: no `agents` parameter in your `query()` options and no markdown file in `.claude/agents/`.

A subagent is a separate agent instance that handles a focused subtask for the main agent. Defining your own becomes useful when you want something the built-in one doesn't give you by name, such as a `code-reviewer` with its own system prompt and a restricted list of tools.